**Will I have to rebuild and re-enable all my scheduled tasks once Claude Desktop switches from our cloud provider to Claude Enterprise?**

Mostly no. Scheduled tasks migrate automatically and keep their state: a task that was on arrives on, and one that was off arrives off. The exception is scheduled Code tasks in folders that Claude Code doesn't trust, which aren't migrated. One later change is worth knowing about. If you can run tasks in the cloud, Claude Desktop can move scheduled tasks in the Claude tab that are on, including migrated ones, to run in your Claude Enterprise organization in the cloud. That move happens in the background without asking you first.